**Questions and answers about the Windsor.ai plugin for Claude**

*What can Windsor.ai do on Instagram?* According to the plugin's Claude marketplace listing, it can publish image posts, carousel posts, video posts and stories. It can also reply to comments, hide them or delete them.

*Can it post to other social networks?* Yes. The listing names publishing to Facebook Pages, LinkedIn Pages and Threads. Comment handling is listed for Instagram only.

*Will a post or an ad go out without approval?* The listing says Claude asks the user to confirm every change before it runs. For advertising it adds that new campaigns, ad sets and ads start out paused.

*What does it cost to try one network?* A single data source, meaning one platform such as Instagram, fits the free-forever plan, which needs no credit card. Additional sources require a paid plan, priced from $19/month for 3 when billed annually.

*Which tools mention the user, login, subscription or contact?* The listing's tool names include `get_current_user`, `get_windsor_login_url`, `get_subscription_url` and `contact_windsor`.

*Are there tools that mention destinations?* There are four: `get_destinations`, `get_destination_setup_info`, `get_destination_tasks` and `create_destination_task`. The listing gives these names without explaining what a destination or a destination task is.